# Plugin versions in the Compliance API activity feed

The Compliance API endpoint `GET /v1/compliance/activities` lists compliance activities for the authenticated tenant. Two activity types describe how a plugin changes over time: one for the creation of a version, and one for a change to the plugin's served version, meaning the version that members are served.

## Creating a version

`claude_plugin_version_created` records that a plugin gained a new version. It names the plugin in `plugin_id`, the new version in `plugin_version_id`, and the marketplace in `marketplace_id`. The boolean `is_initial_version` is true when this version also created the plugin. The `origin` field tells how the version came to exist: `library_publish`, `marketplace_sync`, `upload` or `unspecified`.

## Serving a version

`claude_plugin_served_version_updated` records an update to the served version. Three kinds of event lead to it: an administrator or the owner chose a version, a saved or synchronized version became the served version, or an accepted library submission was published into the plugin. The cause appears in `trigger`, which is `library_publish`, `manual`, `marketplace_sync`, `save` or `unspecified`.

The served version after the update is `to_plugin_version_id`, and the one before it is `from_plugin_version_id`. The two are equal when the update kept the served version. When the plugin had no served version beforehand, `from_plugin_version_id` is unset.

## Where the two types meet

The optional `became_served_version` field on `claude_plugin_version_created` links creation to serving. A true value means the new version was served as soon as it was created, and there may be no `claude_plugin_served_version_updated` record for that change. A false value means the served version stayed as it was. If that version is made the served one later, the feed records the change as `claude_plugin_served_version_updated`.